Lena has just typed the confirmation to remove her consultancy's old company login from Claude Console. She doesn't want to begin connecting the new service until she is sure the old link is gone.

The check is on the "Identity and access" page, and it is the fifth step of switching a Claude or Console organization to a different identity provider. After deleting the single sign-on (SSO) connection, Lena refreshes the page and looks at the SSO button. Its state should have changed from "Manage SSO" to "Setup SSO," which confirms the deletion.

For Console the page is at platform.claude.com/settings/identity, and for a Claude organization it is at claude.ai/admin-settings/organization. Once the button reads "Setup SSO," she moves on to setting up the new identity provider for SSO and provisioning.